Before an email is sent or forwarded in a user's name, Claude stops and asks that user to confirm. The same pause comes before a Teams message, an automatic reply, and any calendar event that Claude would create, change, delete or respond to. It happens in both chat and Cowork, as long as the mode is neither "Automatically approve" nor "Skip all approvals" and the tool is not running under an Always allow choice. This behavior is the "Confirmation required" safeguard for write tools in Claude's Microsoft 365 connector.